**Which endpoint does the data handling status of Claude's prompt caching refer to, and is there any fine print?**

The applicable endpoint is `/v1/messages`, the Messages API. For that endpoint, prompt caching has two eligibility statuses: it is eligible for zero data retention (ZDR), and it is eligible for HIPAA readiness.

The fine print sits on the ZDR side, where restrictions apply to Covered Models. Read the ZDR status as "eligible, with restrictions for Covered Models" and check whether the model you call falls into that group. ZDR eligibility holds for both ways of turning caching on: automatic caching, with one `cache_control` field at the top level of the request, and explicit breakpoints, with `cache_control` on individual content blocks.